Ravi has finished the sales forecast for a drug company and now needs to turn it into operating profit, line by line.

The initiating-coverage skill's valuation reference, in Anthropic's financial-services repository, explains how to project operating expenses in a Discounted Cash Flow (DCF) model. COGS is modeled as a % of revenue, after analyzing historical margins. SG&A is often semi-fixed, so it is modeled as a % of revenue with scale effects. R&D, which the reference calls critical for tech and pharma, is also a % of revenue, and Ravi's company is in pharma. D&A (depreciation and amortization) is based on CapEx (capital expenditure) assumptions. Operating profit then follows:

```
EBIT = Revenue - COGS - Operating Expenses
```

That EBIT figure is the starting line of the next step, unlevered free cash flow.